Which values does a back end send when it pushes an authorization request in the Sign in with Claude beta, keeping them out of the browser? Your app is identified by `client_id` and `redirect_uri`. Each click contributes its own `state`, `nonce` and `code_challenge`. For a basic sign-in, the body also has `"response_type": "code"`, `"code_challenge_method": "S256"` and `"scope": "openid email"`. An app that authenticates with a client assertion adds `client_assertion_type` and `client_assertion`. Send everything as JSON in a `POST` to `https://auth.claude.com/v1/oauth/par`.